An engineering lead, Dmitri, built a Claude Code plugin meant to get Claude to follow his team's code review checklist. Validation passes and the `/plugin` **Errors** tab is empty. His only evidence that it helps, though, is a spreadsheet where he pastes answers from sessions with the plugin on and sessions with it off, then compares them by eye.

Loading without errors doesn't prove much here: a Claude Code plugin can load cleanly and still fail to steer Claude the way its author intends. The command `claude plugin eval` replaces Dmitri's spreadsheet. It runs his test cases with the plugin and without it, then scores the difference between the two.

He writes test cases for the review behavior he wants and runs `claude plugin eval` in his shell, outside the Claude Code session.